# Decision guide: does this belong in an `ant apply` file?

Anthropic's `ant` CLI syncs Claude Managed Agents resources from a repository with `ant apply` (`ant` 2.18.0 or later), tracking their IDs in `claude-lock.json`. Some things fit that model fully, one fits partly, and some stay outside it.

| What you have | Managed by `ant apply`? | What to do |
|---|---|---|
| A new agent, environment, skill, memory store or deployment | Yes | Write a file (or skill directory) and apply it |
| A vault | As a container only | The file creates and renames it |
| A credential | No | `ant beta:vaults:credentials create` or an SDK |
| An uploaded file | No | `ant files upload` with `--file` |
| A session | No | Create it from application code through an SDK, or with `ant beta:sessions create` |
| A resource made in the Console, with `ant beta:agents create` or by an SDK | Cannot be adopted | Reference it by ID |

**An existing resource.** Writing a file that mirrors an agent built in the Console does not bring that agent under management. Applying the file creates a second agent. If your managed files only need to use the existing one, put its ID where a relative path to another file would normally go:

```yaml
agent: agent_01...
environment_id: ../environments/cloud.yaml
```

In this deployment fragment the agent is unmanaged and given by ID, while the environment is a managed file. An unmanaged environment would be written as `env_01...`. Anything else is sent as written.

**A vault you no longer need.** `ant apply` never reads or diffs a vault's credentials, so the repository holds no copy of them. Removing the vault with `--prune` archives it, which purges the secrets inside.